**Troubleshooting: Claude Code worktrees with the sandbox enabled**

Two surprises come up when the Claude Code sandbox is combined with a git worktree, the separate checkout that `claude --worktree <name>` creates.

**Symptom: `git commit` fails with an `index.lock` error.**

Git commands run in a worktree write to the `.git` directory of the main repository, which all worktrees share. Under the sandbox, commands such as `git commit` work when the session is at the worktree's root. By default they fail with this error when `claude` was launched from a subdirectory of the worktree. Start the session at the root, which is where `--worktree` starts it.

**Symptom: a reopened worktree is still at its old commit.**

Claude Code resets an existing worktree to the default branch only under the default `"fresh"` base (`worktree.baseRef`) and only when every condition is met. The sandbox blocks the reset if it restricts file writes in your session, or if the `.claude` settings files of either the worktree or the main checkout enable it. To begin from the latest default branch, fetch and choose a new name:

```bash
git fetch origin
claude --worktree feature-auth-2
```

If the sandbox isn't involved, look for another blocker:

- Git reports uncommitted changes or untracked files (gitignored files don't count).
- The worktree was switched off the branch Claude Code created.
- It holds its own commits that don't count as merged. Merged means the remote branch is deleted and the non-merge commits are on the default branch.

The reset is also skipped in other cases, such as a name that is a pull request or merge request reference, or a worktree whose state Claude Code can't verify.